**Where to read more on parsing and on working implementations**

A Claude Code plugin author who needs full detail on parsing the YAML frontmatter and markdown body of a `.local.md` settings file will find a complete guide in `references/parsing-techniques.md`. For a close look at the multi-agent-swarm and ralph-loop implementations, the file to open is `references/real-world-examples.md`. These are the two reference files that accompany the plugin-settings skill in the plugin-dev toolkit, published in the GitHub repository anthropics/claude-plugins-official.